A traveler standing on a street corner, deciding what to do next, needs a plan that reads well on a small screen, has addresses ready for a map app, and offers a second option when the first place has no room. Believable timing and tips for getting around matter just as much. That kind of on-the-move document is what Claude builds in the daily travel itinerary use case, which Claude Academy labels personal and estimates at roughly 15 minutes of work.